**Getting Owner-allowed domains into your Claude Code session**

After an Owner allows domains under **Allow network egress** in an organization with the unified HIPAA configuration applied, one step is left for the developer who uses **Default** or another personal Claude Code cloud environment. The dialog won't save **Full**, and storing a network secret doesn't open its host unless an Owner has allowed that host. Open the environment's dialog, set **Network access** to **Limited**, save the change, and begin a new session.